**Cowork's workspace disk is filling up on my laptop. Do I have to hunt down its temp files by hand?**

No. Claude Desktop v1.11847.5, released on 2026-06-09, added two ways to recover space for Cowork. The manual one is a menu item named "Free Up Cowork Disk Space", found under Help > Troubleshooting. The automatic one needs no action from you: from that release, Cowork cleaned up caches and old temporary files on its own when its workspace disk ran low. If the menu item is missing from Help > Troubleshooting, check whether your copy of Claude Desktop is older than v1.11847.5.